A technical writer at an events company is preparing an onboarding note for developers who build on the Zoom Video SDK for Web. She has installed the partner-built Zoom plugin from `anthropics/knowledge-work-plugins` and wants to tell them where each kind of help sits.

The plugin's video-sdk/web skill, whose `SKILL.md` serves as overview and navigation guide, sorts its files into four folders:

- `concepts/` holds the core architectural patterns: the SDK architecture pattern and the singleton hierarchy, a 4-level navigation guide to the SDK.
- `examples/` holds complete working code for session join, video rendering, screen share, event handling, chat, command channel, recording, transcription, React hooks and framework integrations.
- `troubleshooting/` holds `common-issues.md`, a quick diagnostic workflow.
- `references/` holds `web-reference.md` (API hierarchy, methods, error codes) and `events-reference.md` (all event types).

A developer who needs a method signature would open `references/web-reference.md`, and one adding live captions would open `examples/transcription.md`.